A driver types a question about a quote into Anthropic's example Claude insurance chat, written in Python with Streamlit. Their text is echoed as a user message, a spinner shows within the assistant message while the bot works, and the complete reply then fills an empty placeholder. In code, `st.chat_input` captures the text, `st.spinner` shows the wait, `chatbot.process_user_input` (a `ChatBot` method) returns the reply, and `st.empty()` provides the placeholder:

```python
chatbot = ChatBot(st.session_state)

if user_msg := st.chat_input("Type your message here..."):
    st.chat_message("user").markdown(user_msg)

    with st.chat_message("assistant"):
        with st.spinner("Eva is thinking..."):
            response_placeholder = st.empty()
            full_response = chatbot.process_user_input(user_msg)
            response_placeholder.markdown(full_response)
```